**The `telemetry` section of `gateway.yaml`**

`telemetry` is the optional section that configures how the Claude apps gateway forwards observability data. The Claude Code CLI sends metrics, logs and, when enabled, traces to the gateway using OpenTelemetry Protocol (OTLP) over HTTP. The gateway relays them verbatim to each configured destination, listed under `forward_to`. Each destination opts into signals separately, and the default is metrics only:

```yaml
telemetry:
  forward_to:
    - url: https://otel-collector.internal.example.com
      metrics: true
      logs: false
      traces: false
```

To skip the relay so that sessions export straight to your collector, name the collector in a policy.